**Q: I'm new to the AI Adoption plugin. Am I right that its task-profile skill reads the same sessions as the spend-analysis skill and just asks a different question of them?**

Yes, that's correct. AI Adoption, a plugin in the Claude marketplace, has two skills that draw on the same Claude Code and Cowork sessions. The spend-analysis skill you mean is token-doctor, which diagnoses where your spend goes. The task-profile skill mines those same sessions for a different result, a structured task profile. According to the plugin's listing, that profile shows what you do with AI, how often you do it, and how successfully. Where token-doctor looks at measures such as model mix and cache rebuilds, task-profile describes the tasks themselves.